**Q: Can someone show me realistic values for a Claude Tag Bundle credential? I want my mock to look like the real thing.**

Here is an excerpt of the example credential for the Claude API's beta List Bundle Credentials endpoint, with some fields left out:

```json
{
  "id": "apc_01SvpyRQK3nN6eH9uhRA7n1q",
  "allowed_hosts": ["api.example.com"],
  "last_used_at": null,
  "path_prefixes": ["/api/v1/"],
  "read_only": false,
  "type": "bundle_credential"
}
```

In this example the `type` is `"bundle_credential"` and the `id` starts with `apc_`. Both `allowed_hosts` and `path_prefixes` are arrays with a single entry. `read_only` is false and `last_used_at` is null, so the code that reads your mock should cope with a null in that field. Apart from showing the shape, these are sample values that your own credentials need not share.